The director of a small museum wants an interactive exhibit about the local river, but she is unsure what kind of specialist it takes. It might need an animator, a developer, a writer, or several people working together, so she does not know what skill to search for.

Fiverr's MCP in the Claude marketplace has a route for projects like this one. For more complex or ambiguous projects, a user can hand a brief to Mira, Fiverr's AI headhunter. Fiverr's listing says that Mira matches the user with suitable freelancers or teams, so the result is not limited to a single person.

The director writes a brief that describes the exhibit and hands it to Mira from the conversation. The MCP's tools include `take_brief_to_mira` and `talk_to_mira`. One condition applies: submitting a brief through Mira may require signing in to a Fiverr account.